The pull request review crew in claude-quickstarts, a crew of Claude agents that proves bugs with failing tests, runs pytest only. It reads its settings from the base branch, so a pull request can't change the rules it's judged by. The `--setup` option picks one of six setups, such as `cheap` or `thorough`, and the project's GUIDE.md says when to pick each one.